Claude Fable 5.2, with the model ID `claude-fable-5-2`, is the latest Fable model and Anthropic's most capable model open to all customers. It is built for demanding reasoning and long-horizon agentic work. Its documented release details cover breaking changes, feature support and pricing. Two checks come before adoption: the migration guide lists breaking changes that matter for existing code, and an organization with a zero data retention (ZDR) arrangement should review the model's data retention requirements.